**Setting `crossSessionInbound` to `"hold"` in Claude Code**

The `"hold"` value of the Claude Code setting `crossSessionInbound` keeps messages from your other sessions, such as `SendMessage` messages, from being delivered to Claude. Claude Code shows a notice for each held message instead. Put this in settings.json:

```json
{
  "crossSessionInbound": "hold"
}
```

Holding differs from the other two values: `"accept"` hands the message to Claude, and `"refuse"` discards it.